`workspace_user`, `workspace_developer`, `workspace_admin` and `workspace_billing` are the four workspace roles on Claude Platform. They form a separate list from the organization roles of a Claude Console organization, which are `user`, `claude_code_user`, `developer`, `billing` and `admin`. Workspaces and workspace members are among the things that the Admin API, under `https://api.anthropic.com/v1/organizations/*`, manages programmatically.